**Which Cardboard tools cover projects, timelines and jobs?**

The Cardboard plugin, an AI video editor in the Claude marketplace, lists several tools in this area. Grouped by name:

- Projects: `create_project`, `list_projects`, `project_status`
- Timelines: `apply_timeline`, `check_timeline`, `print_timeline`
- Export and jobs: `export_video`, `job_status`, `cancel_job`
- Account and documentation: `account_usage`, `docs`

That makes eleven tools. They sit alongside the plugin's tools for handling and analyzing media. Cardboard saves projects to the user's Cardboard account, and a finished video can be exported as a 4K MP4.